**My cost spreadsheet has Claude Sonnet 5.5 cache reads at $0.20 per million tokens, but I can't make that fit Anthropic's benchmark pricing. What am I missing?**

Your spreadsheet holds the launch price. The current cache-read price for Claude Sonnet 5.5 is $0.10 USD per million tokens, half of the $0.20 USD it launched at. A cache read is prompt content served from the prompt cache on the Claude API.

For its September 24, 2026, Claude Sonnet 5.5 runs, Anthropic took each run's recorded token counts and priced the cache reads at the current $0.10 USD. Ten million cache-read tokens therefore count as $1 USD in those figures, where your sheet would show $2 USD. Change only the Sonnet 5.5 row, because cache-read prices differ from model to model.